`order_by=connector_name`, when sent explicitly to the Claude API's `GET /v1/organizations/analytics/connectors` (Claude Enterprise plan, `read:analytics` scope), returns 400 if the request also has `group_by[]` or a filter on `product`, `rbac_group_id` or `user_id`. Sending the sort direction `order` without the sort field `order_by` fails the same way under those conditions. This request returns 400:

```
GET /v1/organizations/analytics/connectors?date=2026-06-10&group_by[]=user_id&order_by=connector_name
```